Kenji runs a test-automation service in which an agent starts long jobs in the background and sometimes cancels them. His activity log shows the jobs starting, and he wants a matching entry for each one that was stopped.

The `TaskStop` tool in the TypeScript Agent SDK supplies that entry. After stopping a background task, it returns a `TaskStopOutput` as confirmation. Three string fields are always included: `message`, `task_id` and `task_type`. A fourth, `command`, is optional, so the log line must still make sense without it. The two task fields are spelled with underscores, which matters when Kenji maps them to his log columns.

```typescript
type TaskStopOutput = {
  message: string;
  task_id: string;
  task_type: string;
  command?: string;
};
```